Preparing for an audit, a quality systems coordinator has two reports of leaking valve seats on her desk. One is the first of its kind. The other describes a leak that came back after the team had signed off a fix. She wonders whether they deserve the same weight.

According to the `ncr-writeup` skill in Anthropic's Claude for Manufacturing plugin, they do not. A recurrence after a closed CAPA (corrective and preventive action) is a materially more serious finding than a first occurrence. The skill gives three things it can mean: the fix did not work, it was never really implemented, or it addressed a symptom. Such a recurrence changes what happens next and who needs to know. In an audit, the skill says, it is the difference between a minor observation and a systemic finding, which is why Claude is told to report whether the earlier action held.